**Remote or local: locating a Cowork transcript**

The kind of Cowork session decides the path that a Claude Enterprise organization uses to fetch its transcript. Sessions run on a user's machine, Claude Code sessions included, sit under `/v1/compliance/apps/sessions/local`, released in beta on August 11, 2026. Those started on claude.ai web or mobile sit under `/v1/compliance/apps/sessions/remote`, released in beta on August 3, 2026. No new credential is involved: both paths belong to the Compliance API and take the existing Compliance Access Key with the `read:compliance_user_data` scope.